A Makefile at a 3D-printing service feeds a YAML file into the `ant` command-line tool on standard input and passes a single beta name. It is meant to let a print-queue agent read customer tickets.

Both habits are risky when creating a `wag` credential, the vault entry for workload authorization grants (beta) in self-hosted Claude Managed Agents. Some `ant` releases drop `scope` from standard input with no error, so `auth` goes in the `--auth` flag. The `--beta` flag replaces the default beta instead of adding to it, so both names are listed:

```bash
ant beta:vaults:credentials create \
  --vault-id vlt_011CZkZDLs7fYzm3hXhGLUvx \
  --display-name Tickets \
  --beta managed-agents-2026-04-01,self-hosted-2026-12-01 \
  --auth '{type: wag, mcp_server_url: "https://mcp.example.com/tickets", scope: "tickets:read"}'
```

Among the steps that give an agent access, only this credential-creation request needs `self-hosted-2026-12-01`. The Makefile's other requests for that setup, such as creating the vault, go without it.